Priya has just set up a fresh Ubuntu machine and wants to compile a desktop video-calling app that has a window, buttons, a camera view and sound. Before she can build anything, she needs to know which system packages to install.

The Zoom partner-built plugin in Anthropic's knowledge-work-plugins repository covers this in its "SDK Wrappers and GUI Integration" guide. For a Linux GTK app on the Zoom Video SDK, the guide lists six Ubuntu/Debian packages, all installed with `sudo apt install`:

```bash
# Ubuntu/Debian
sudo apt install build-essential cmake
sudo apt install libgtkmm-3.0-dev libsdl2-dev
sudo apt install libasound2-dev libcurl4-openssl-dev
```

The list follows the app's design. The guide's GTK app is written in C++ with GTKmm, draws its video with SDL2, links against ALSA and builds with CMake. The remaining entries are `build-essential` and `libcurl4-openssl-dev`. These commands are written for Ubuntu and Debian.